Suppose an analyst on a Claude Team or Enterprise plan builds a plugin, a package of skills, connectors and sub-agents, and gives five colleagues access. When she later improves one of its skills, all five get the improved version the next time they use it, with no new file to send. None of them can alter the contents; a colleague who needs a change must request it from her or create a separate version. This is how plugin sharing works in Claude: recipients get view-only access that lets them enable and use the plugin.